A bride's seamstress might discard old measurements after a refit, and a made-to-measure clothing shop's order assistant needs to do the same. Its conversations on the Claude API stretch over many fittings, and early fabric-stock checks still sit in the history. The developer's workaround is a "start new chat" button that customers dislike.

Context editing on Claude Platform removes the need for that button. It takes old `tool_result` blocks, the outputs of earlier tool calls, out of the conversation history once they have served their purpose, and the conversation carries on without a restart. It fits long conversations in which early results are no longer relevant, such as a stock check for a fabric the customer later rejected. Its target is old results; definitions loaded upfront are a matter for tool search.